For a Claude API message thread, the feature that lets later calls in a conversation carry only their new messages, a call sent twice is a conflict. Two common client patterns do this. One is the hedged request, and the other is a retry issued by the client. An application that uses either pattern has a lever in play that clashes with the thread, so both belong on the list of things to review before threading is proposed.